Tool annotations are one of the review areas in the directory checklist of the `build-mcp-app` skill (`mcp-server-dev` plugin). Every tool in a remote MCP app submitted to the Claude connector directory must set `annotations.title`, along with whichever hints are relevant to it. Fetch and search tools set `readOnlyHint: true`. Tools that write set `destructiveHint` / `idempotentHint`. A tool that reaches an external system sets `openWorldHint: true`.